**Entering the Verification Portal from your cloud provider**

If the organization that creates your user profiles is on Claude Models on Google Cloud (Anthropic managed), you reach the Claude Console from Google Cloud. If it is on Claude Platform on AWS, you enter the Console from AWS and need the **Admin** role to proceed. The path to the Platform Zero Data Retention terms is then identical: go to platform.claude.com/settings/grants, the Grants or Programs page, and click **Open Verification Portal**.